Deleting an Amazon S3 storage destination in Enterprise Frontier Safeguards (EFS, in beta) on Claude Platform removes nothing from the bucket itself. Transcripts, Safety Cases, and your team's responses may remain, readable by anyone who has access to the bucket and its key. Empty the bucket completely, earlier file versions included, before anyone uses it as customer-owned storage again.